Every interaction with Wondr Health's AI coach is logged and can be inspected, because LangSmith captures full conversation tracing. Verbosity and content accuracy are checked and scored by custom automated evaluators, while orchestration is the job of LangGraph. No request reaches the model until an API gateway has screened it for authentication, rate limiting and participant data filtering. These components form part of the architecture of Wonda, the Claude-powered coaching layer.